The Claude API's Remove User endpoint can be called from a shell with curl to remove a member from the organization:

```bash
curl https://api.anthropic.com/v1/organizations/users/$USER_ID \
    -X DELETE \
    -H 'anthropic-version: 2026-10-21' \
    -H "Authorization: Bearer $ANTHROPIC_API_KEY"
```

`$USER_ID` supplies the ID of the User, `-X DELETE` sets the HTTP method, and the `Authorization` header passes `$ANTHROPIC_API_KEY` as a bearer token. The `anthropic-version` header is optional here.